An idle WebSocket connection to Zoom does not stay open, because Zoom closes connections that sit idle. To keep a persistent event stream alive, the client must send heartbeats, meaning regular signals on the open socket. This requirement comes from the keep-alive guidance in `setup-zoom-websockets`, a reference skill in the partner-built Zoom plugin for Claude, which is published in the `anthropics/knowledge-work-plugins` repository on GitHub.